**What happens to agent memory on `terraform destroy`? One of our memory stores is already archived.**

The archived store is the exception. For Claude Managed Agents memory in the Anthropic Terraform provider, destroy deletes an `anthropic_beta_memory_store` unless it's archived, so your archived one isn't deleted. An `anthropic_beta_memory` resource represents a document, and destroy deletes that document.

If the same configuration has other agent setup, expect deletion there too: `anthropic_beta_environment`, `anthropic_beta_vault` and `anthropic_beta_vault_credential` are each deleted. All of these `beta_` types call beta APIs. Some provider resources have deletion protection switched on by default, and while it's on, `terraform destroy` stops with an error instead.